**We're on a pre-1.0 release of the Anthropic TypeScript SDK. I believe our Claude requests already use API version `2026-10-21`. Correct?**

They don't. Version 1.0.0 of `@anthropic-ai/sdk` is the first release of the Anthropic TypeScript SDK to use Claude API version `2026-10-21`, so the releases before it use an earlier API version.

This follows from how the SDK handles versions. Every Claude API request uses an API version, and the SDK's requests use the one that was current when its major version was released. Reaching a newer API version takes an upgrade to a new major version of the SDK. For `2026-10-21`, that means moving your project from its pre-1.0 release to major version 1, which begins at 1.0.0.